Claude Cowork artifacts created on or after August 19, 2026 work like any other Claude artifact. They are not live artifacts, the name reserved for artifacts made in Cowork before that date. One exception applies: organizations that use customer-managed encryption keys (CMEK), zero data retention (ZDR), or a HIPAA-ready configuration keep using live artifacts.